**Q: If workflows are more reliable on the Claude API, what does an agent actually buy me?**

Flexibility is the main gain. An agent gives Claude a set of basic tools and lets it plan how to use them, whereas a workflow is a predefined series of calls dedicated to specific types of tasks. Because Claude can combine its tools in unexpected ways, one agent can complete a wide variety of tasks, which makes task completion far more flexible.

The user experience is more flexible too. A workflow generally constrains users because the exact inputs to the flow must be known. The price of an agent is a lower successful completion rate, less predictable behavior and harder testing.